Getting a normal answer back from Claude on Vertex AI says nothing about whether the end-customer ID in the request points to a real profile. The same holds on Amazon Bedrock. If a gateway copied a customer's ID incorrectly, for instance, a test that only checks for success on these two platforms can't be relied on to reveal the mistake. The identifier in question is the user profile ID, the `uprof_` value returned when the customer's profile was created.